For the change record at a commercial bakery's production-planning tool, the release manager wants one printed line showing which encryption key ended up on which workspace. The developer had planned to echo back his own input variables.

The Admin API's response is better evidence. On Claude Platform, a customer-managed encryption key (CMEK) is attached with `client.organization.workspaces.update()` in the Python SDK, given the workspace ID, which begins with `wrkspc_`, and the external key ID. The returned workspace reports the attached key in `external_key_id`:

```python
import anthropic

client = anthropic.Anthropic()

workspace = client.organization.workspaces.update(
    "<workspace-id>", external_key_id="ekey_<id>"
)

print(f"id: {workspace.id}")
print(f"external_key_id: {workspace.external_key_id}")
```

The request can be refused, which is why echoing the inputs proves nothing. Both IDs are worth checking beforehand: attaching is irreversible, and Anthropic can't recover the protected data if the key is deleted.